**Q: I'd like to print every tool call and reply as the Go tool runner works, not only the last message. How?**

Range over `All()`. On the Anthropic Go SDK's `BetaToolRunner`, created with `client.Beta.Messages.NewToolRunner`, this method iterates over each message in the conversation with Claude and yields a message and an error. To tell the content blocks apart, type-switch on `block.AsAny()`:

```go
for message, err := range runner.All(ctx) {
	if err != nil {
		log.Fatal(err)
	}
	for _, block := range message.Content {
		switch b := block.AsAny().(type) {
		case anthropic.BetaTextBlock:
			fmt.Println("[assistant]:", b.Text)
		case anthropic.BetaToolUseBlock:
			fmt.Printf("[tool call]: %s(%v)\n", b.Name, b.Input)
		}
	}
}
```

An `anthropic.BetaTextBlock` holds Claude's text in `Text`, and an `anthropic.BetaToolUseBlock` holds the tool's `Name` and `Input`.